Holding the right Google Cloud role and having organization-level access come before any configuration. The role is `roles/claude.admin`, granted on the project whose organization will use the feature. With both in place, work moves from cloud resources (a storage bucket and an encryption key) to enabling the feature on a workspace, and ends with a check of the result. That sequence sets up Enterprise Frontier Safeguards, in beta on Claude Models on Google Cloud (Anthropic managed).